# Questions and Answers on the Coverage of the AngelList Plugin for Claude

**What does AngelList say about its role in running a fund?**
In its Claude marketplace listing, AngelList calls itself "the system of record your fund already runs on." It also makes a comparative claim, which is its own: that it runs more of a fund's operations than any other platform.

**Which operations does that claim cover?**
The listing names formation, banking, capital calls, distributions, taxes and reporting. It says that AngelList MCP, on which the plugin is built, makes all of these queryable from wherever the user works.

**Are there tools for firms and companies?**
Yes, and each subject has two. Firms have `get_firm` and `list_firms`, while companies have `get_company` and `list_companies`.

**What about closes and deployments?**
Both are paired in the same way. The names are `get_close` with `list_closes`, and `get_deployment` with `list_deployments`.

**Which tools mention vehicles, rolling funds or subscriptions?**
The tool list includes `get_vehicle`, `get_rolling_fund` and `get_subscription`. A further get tool is called `get_me`.

**Is there anything named for assets or partners?**
Two list tools carry those names, `list_assets` and `list_partners`. Together with `get_me`, `get_rolling_fund`, `get_subscription` and `get_vehicle`, they appear in the tool list in addition to the paired get and list tools and the document tools.